**Comparison: the two spreadsheet skills in GL Reconciler**

The GL Reconciler plugin for Claude contains four skills, named audit-xls, break-trace, gl-recon and xlsx-author, and its marketplace listing also includes a separate component called gl-reconciler. Two of the skills, audit-xls and xlsx-author, deal with spreadsheets. One checks a spreadsheet and the other creates one.

| | audit-xls | xlsx-author |
|---|---|---|
| Purpose | It audits a spreadsheet. | It produces a .xlsx file on disk. |
| Listed focus | It looks at formula accuracy, errors and common mistakes. | It works headless instead of driving a live Excel workbook. |
| Scope or setting | It covers a selected range, a single sheet, or the entire model. | It is meant for managed-agent sessions with no open Office app. |

The audit-xls skill varies by how much of the spreadsheet it examines. The narrowest scope is a selected range, the middle one is a single sheet, and the widest is the entire model. The listing also mentions financial-model integrity checks, such as balance sheet balance, which it abbreviates as "BS balance."

For xlsx-author, the defining condition is the environment. Headless means that the file is written without an open application window. In a managed-agent session where no Office app is open, the skill saves its output as a .xlsx file on disk and does not operate a live Excel workbook.